`predecessor_missing` is the preserved-thinking pattern reported when thinking blocks are removed from the middle of a Claude conversation. One trigger is a harness that strips thinking blocks on a model switch, or rebuilds the history from what each model was shown. Either is a prefix break, meaning an edit to the content before a replayed block, and the reasoning is gone for good when the conversation returns to the original model. The fix is to stop stripping: the Claude API already leaves out blocks the current model cannot read.